Client code that parses errors and reads session events from hosted Claude Managed Agents meets the same error format and event stream, on the same routes, when it talks to a self-hosted server. This is why no second Managed Agents SDK is needed. The review ahead of a move concerns features instead: some hosted ones are missing, some act differently, some stay off until a server setting is made, and some exist only when self-hosted. Check the inference provider too, since features such as fast mode and web tools depend on it.